**Can a conversation stored by the Messages API be fetched or removed?**

No call does that. After a `POST /v1/messages` request with the `thread` field stores a conversation, the Claude API provides no way to retrieve it, enumerate stored conversations or delete one on demand. These short-lived stored conversations are message threads, a beta feature found solely on the Messages API. Managed Agents also uses the word "thread", but there it means a session thread within a Managed Agents session, which is a different feature served by its own endpoints.